`DISABLE_TELEMETRY` does more in Claude Code than its name says. Set through the `env` block of managed settings, the policy an organization deploys to its developers, it stops operational telemetry to Anthropic and also turns off feature-flag fetching. Both effects apply to the developers the policy reaches.

```json
{
  "env": {
    "DISABLE_TELEMETRY": "1"
  }
}
```

An organization that deploys this to end telemetry gets the feature-flag change along with it.